**From a chat remark to a finished task in five steps**

A user of the email-agent demo (in the `claude-agent-sdk-demos` repository) might mention an unpaid invoice and end up sending a reminder with one click. Five stages connect those two moments. First the chat agent fills a template with parameters, producing an action instance. The client then draws it as a button, the user presses that button, the server runs the code behind it, and the outcome shows up in the chat. The demo's Actions Specification (v2) calls this sequence the action lifecycle.